Management at a dairy cooperative hasn't decided where its feed-price agent will run: the Claude API, Google Cloud or Microsoft Foundry. The developer fears that each option forces a different model on an agent that clicks through merchants' websites.

For the browser use tool (`browser_toolset_20260801`), which lets Claude operate webpages in your own browser, four platforms offer an identical model list through the Messages API. They are the Claude API, Claude Models on Google Cloud (Anthropic managed), Claude Models on Google Cloud (Google managed) and Microsoft Foundry (hosted on Anthropic). The shared models are:

- Claude Opus 4.8, 5, 5.5 and 5.6
- Claude Sonnet 5, 5.5 and 5.6
- Claude Haiku 5.5
- Claude Fable 5, 5.1 and 5.2
- Claude Mythos 5, 5.1 and 5.2

She can choose any of these fourteen now. Microsoft Foundry (hosted on Azure) is a different platform with a shorter list.